If you aren't issuing the server certificate for your MCP tunnel in Claude Enterprise, the server certificate requirements don't apply to you. Once you do issue it, they all take effect, starting with format: PEM encoding for both the certificate and its key, and no passphrase on the key. The names to give those two files are `tls.crt` for the certificate and `tls.key` for the key.